A button inside an MCP App can ask Claude for a plan when a person clicks it: the app sends Claude a message, using the capability named Messages. Moving a file out of the app and onto the user's device is handled by a separate capability named Downloads. Both belong to MCP Apps, which are interactive interfaces that an MCP server renders within a conversation in Claude.